# Questions and answers: Compliance API settings with wider scope than their names

These answers concern boolean settings returned by `GET /v1/compliance/organizations/{organization_id}/settings`, the Compliance API call for an organization's effective (enforced) settings.

**Does the "Chat" setting affect anything besides chat?**
Yes. `chat_enabled` also governs whether members can use projects outside Cowork. Whether unified Chat and Cowork is on is a separate value, `chat_cowork_unified_enabled`, labeled "Chat and Cowork unified".

**Why did Cowork's cloud scheduled tasks stop after a Claude Code change?**
Check `claude_code_routines_enabled`. Its admin setting, "Scheduled tasks", controls whether members can create scheduled and webhook-triggered tasks that run Claude Code in the cloud, and switching it off turns off Cowork's scheduled tasks in the cloud as well.

**Does that switch stop every scheduled task?**
No. Scheduled tasks that belong to Claude Tag can still run.

**Our admin console has nothing called "Ask your org". Which setting is `ask_your_org_enabled`?**
An organization can give the feature its own name, and the label then shows that name. The flag reports whether members can search across the organization's connected sources.

**Why is `centralized_management_enabled` missing from the response?**
It describes the whole parent organization, namely whether the parent is enrolled in Centralized Management. The endpoint returns it only to API keys that are not restricted to a single organization, so a key limited to one organization does not see it.